**Will my Claude account get penalized if I click on the crisis banner, or if I ignore it?**

Neither choice affects your account. The crisis support banner in Claude offers resources such as helplines or a safety plan tool, and you decide whether to use them. There are no consequences for your account based on that decision. If the banner doesn't feel relevant to your situation, you can simply dismiss it. The resources are there to make it easier to get help if you want it, and they stay within reach afterward: helplines are listed at claude.findahelpline.com, and you can make a safety plan on the website of Koko, the nonprofit that provides the tool.